Reading about a technique is one thing, and having code to reproduce is another. A programmer who wants the second for work with Claude should look for replicable code samples and implementations. Claude Platform, which comprises the Claude API, its SDKs and its tools, gathers these in a resource named the Claude Cookbook, available at https://platform.claude.com/cookbook.